**I'm new to this and haven't installed any fonts. Will Anthropic's brand styling skill break if my machine lacks the right ones?**

It won't break. The brand-guidelines skill in Anthropic's anthropics/skills GitHub repository uses Poppins and Lora when they are installed on the system, and it switches automatically when they are missing: Arial takes over for headings and Georgia for body text. Because of that fallback, the skill states "No font installation required - works with existing system fonts". It does add a recommendation, though: for best results, install Poppins and Lora in your environment beforehand. Without them you get the substitute fonts instead of Anthropic's brand typefaces.